# Claude Code Governance Questions: Where to Look

Claude Academy's "Set up and govern Claude Code" page addresses the whole path of bringing Claude Code to an organization, with governance alongside setup and rollout. The questions below show which listed resource matches each governance topic.

**Where is Claude Code's security approach described?**
In the Security model guide, one of the governance references for organizations.

**Is there a guide about settings managed from the server side?**
Yes. The Server-managed settings guide is the reference for that topic.

**What covers data handling?**
Two separate guides do: Zero data retention and Data usage. They are listed individually, so a reader interested in data should check which of the two matches the question.

**Where do legal topics belong?**
The Legal and compliance guide has them. It completes a group of five governance guides, together with the security, settings, retention, and data usage guides above.

**How can an organization follow its use of Claude Code?**
Two references deal with tracking. One is the Team usage analytics guide, and the other is the Monitoring with OpenTelemetry guide.

**Which resource explains the invoice?**
The Enterprise billing overview. It describes how usage on a Claude Enterprise plan is metered and how that usage is invoiced. A question about charges on an Enterprise plan belongs there, while a question about observing a team's use of Claude Code belongs with the analytics and OpenTelemetry guides.